**When tres-report-create triggers**

tres-report-create, a skill in the TRES Finance plugin for Claude Code, is written to trigger on any request to create a report. Its description lists example phrases including "create a report", "generate a report", "export", "run a report" and "give me a CSV/XLSX of". If it is unclear which report the user needs, the skill tells Claude to use the tres-report-advisor skill first and then come back to tres-report-create to generate it.